# Glossary of Jira Cloud API Objects: Projects, Filters, Dashboards and Worklogs

Each entry gives the endpoints listed in the Jira API reference of the jira-api skill in Anthropic's claude-tag-plugins repository.

**Project.** Created by `POST /rest/api/3/project`. The request body has six fields: `key`, `name`, `projectTypeKey`, `projectTemplateKey`, `leadAccountId` and `description`.

**Project type key.** The value of `projectTypeKey` when a project is created. It is `software`, `business` or `service_desk`.

**Project statuses.** Returned per issue type by `GET /rest/api/3/project/{keyOrId}/statuses`.

**Project role.** Listed by `GET /rest/api/3/project/{keyOrId}/role`. Each role in the response maps to a URL for that role's members.

**Saved filter.** A stored search that holds a JQL query in its `jql` field. `GET /rest/api/3/filter/search` searches saved filters, `GET /rest/api/3/filter/{id}` fetches one with its `jql` included, and `POST /rest/api/3/filter` makes a new one from `name`, `jql`, `description` and `favourite`. The field name uses the British spelling `favourite`.

**Dashboard.** Listed by `GET /rest/api/3/dashboard`. A parameter named `filter` narrows the list and takes the value `my` or `favourite`.

**Worklog.** A record of time logged on an issue. One worklog is addressed at `/rest/api/3/issue/{keyOrId}/worklog/{id}`, which supports `GET` to read, `PUT` to edit and `DELETE` to remove.

**Incremental worklog sync.** The purpose of `GET /rest/api/3/worklog/updated`. Given a timestamp, it returns the IDs of worklogs that have changed since then.